What geometry a customer sent determines how a quote line proceeds. Written specifications without a drawing (`A`) yield a rough-order-of-magnitude figure (ROM) at most, never a firm quote. A bare part number for a repeat part (`none`) becomes a question or is priced from its routing after Gate 3. A STEP or 3D file alone (`C1`) is imported and read with nothing generated; STEP import is unverified. A drawing is `C2`, the normal case, or `B` when a different prior part's named model is adapted and saved as new. Customer-inquiry-intake in Claude for Manufacturing records this as `geometry_path`, with `geometry_inputs` listing name, type, revision and source.